Porting web filtering from a Claude Messages API integration to Managed Agents (beta) means moving the setting, not renaming it. What sat on the web tool inside each request now belongs on that tool's entry, `web_search` or `web_fetch`, in the agent toolset. The lists must also meet Managed Agents limits: up to 64 ASCII domains each, with no paths for `web_fetch`. The field names stay `allowed_domains` for permitted hosts and `blocked_domains` for forbidden ones.